Jonas wanted a different AI model for one tricky refactoring job in Claude Code. He switched, finished the job, and found the next morning that his new session had started on that model too.

That is how `/model [model]` works in Claude Code: it switches the model and saves the choice as the default for new sessions. For a one-off change, Jonas should run the command with no argument, which opens a picker:

```
/model
```

Pressing `s` on a row switches to that model for the current session only, so his default for new sessions is left alone. For models that support it, the left and right arrows adjust the effort level, which is how much reasoning the model applies. When he does want a lasting change, he passes the model as the argument.